**Fundraise Up for Donors: An Overview**

Fundraise Up for Donors is a plugin listed in the Claude marketplace. Its tagline reads "Give to a nonprofit without leaving the conversation," and its purpose is to give an AI assistant access to the nonprofits that are on the Fundraise Up platform.

A donor can begin in either of two ways. Someone who already knows where the gift should go names the organization. Someone who has only a cause in mind describes that cause. According to the marketplace listing, the assistant then does three things: it finds the nonprofit, it lists that nonprofit's active campaigns, and it initiates a donation. The donation goes through the nonprofit's own Fundraise Up checkout.

Seven tools come with the plugin. Their names fall into three groups by subject:

- **Organizations:** `get_organizations`
- **Campaigns:** `get_campaigns` and `search_campaigns_by_intent`
- **Donation sessions:** `create_donation_session`, `update_donation_session`, `confirm_donation_session` and `get_donation_session_status`

The grouping lines up with the flow that the listing describes. One tool name refers to organizations, two refer to campaigns, and the remaining four, more than half of the set, refer to a donation session. Those four names carry the verbs create, update and confirm, along with a request for status.